# Worked Example: Assembling and Finishing a PDF with qpdf

Suppose you want one document built from parts of three files, prepared for the web and then password protected. qpdf is a command-line PDF tool, and the REFERENCE.md of the pdf skill in Anthropic's anthropics/skills repository lists a command for each step.

**Step 1: Unlock a protected input.** If one of the files is encrypted, qpdf can write a decrypted copy, but only when you know the password. Here `secret123` stands for that password.

```bash
qpdf --password=secret123 --decrypt encrypted.pdf decrypted.pdf
```

**Step 2: Select pages.** The first command merges pages 1-3 of `doc1.pdf`, pages 5-7 of `doc2.pdf` and pages 2 and 4 of `doc3.pdf`. The second is the form REFERENCE.md uses to take a complex range from a single file.

```bash
qpdf --empty --pages doc1.pdf 1-3 doc2.pdf 5-7 doc3.pdf 2,4 -- combined.pdf
qpdf input.pdf --pages input.pdf 1,3-5,8,10-end -- extracted.pdf
```

**Step 3: Optimize.** According to REFERENCE.md, `--linearize` prepares a file for the web by linearizing it for streaming, while `--optimize-level=all` removes unused objects and compresses. Substitute your merged file for `input.pdf`.

```bash
qpdf --linearize input.pdf optimized.pdf
qpdf --optimize-level=all input.pdf compressed.pdf
```

**Step 4: Protect and verify.** The encryption command takes the values `user_pass` and `owner_pass` and sets specific permissions with `--print=none` and `--modify=none`. The second command reports the file's encryption status.

```bash
qpdf --encrypt user_pass owner_pass 256 --print=none --modify=none -- input.pdf encrypted.pdf
qpdf --show-encryption encrypted.pdf
```